An instructional designer at a community college took pages of notes during a course on teaching with AI, and now she can't decide which ones to reread before the closing test. Her course is AI Fluency for educators from Claude Academy, and its final quiz has a stated scope. The questions revisit the 4D Framework, the framework taught in the course. They ask how that framework applies to course design and to learning objectives. They also cover the part it plays when an educator develops assessments and learning materials with AI. She can sort her notes into those three groups, the framework itself, its application to design and objectives, and its role in building assessments and materials, and review them before starting the 6 questions.